# Design note: files, images and attachments across a long Claude Code session

Claude Code 2.1.333 (November 30, 2026) adjusted what carries forward at three moments in a session: a compaction, a refused request and a resume.

**After a compaction.** Compaction, the step that `/compact` runs, stopped re-attaching uploaded files, downloads and saved tool results afterwards. They remain usable, because Claude can read them again when it needs them. Authors of mods, the extensions that hook Claude Code's events, have a related change to handle: the text that `/compact` prints was rerouted to reach `session.append` by door `compaction`, which breaks any mod still matching it on door `command`.

**After the API refuses images.** When the API refuses images for their size and lists them, recovery became more precise. Claude Code removes only the images that were listed, and they stay removed on later turns.

**After a resume.** A mod's `prompt.attachment` hook may have rewritten an attachment or left it out. The release made a resume reuse that result rather than ask again. The reuse does not happen when a new mod hooks it or when `$.ui.invalidate('prompt.attachment')` is called.

**Uploads through the Artifact tool.** One size ceiling moved in the same release. Asset uploads with the Artifact tool began accepting files of up to 32 MiB, where the earlier limit was 20 MiB.